# Who can open the mcpdo socket on macOS and Linux

On a Unix machine with several accounts, other non-root users cannot reach the socket through which MCP Inspector v2's mcpdo commands talk to their background daemon. Two parties still can: root, and every process running under your own account. The boundary comes from file modes. Both the socket and the lock file are `0600`, and they sit in a folder you own that is set to `0700`, tightened if it existed beforehand, and required to be a real directory rather than a symlink. That folder is the `mcpdod` daemon directory.